Whether a Fable or Mythos request can rely on schema enforcement depends on the organization that sends it. Outside a CMEK organization, versions 5, 5.1 and 5.2 of both Claude Mythos and Claude Fable can hold responses and tool inputs to a JSON schema. Inside one, they can do neither, so drop `output_config.format` from the request, drop `strict` from the tools, and check the output in code. The two unavailable features are JSON outputs and strict tool use, which the Claude API groups as structured outputs.